For a streaming customer-support chat, an engineer wants the cost dashboard to record whether each retry after a refusal got its discount. So far he estimates this by comparing invoices at the end of the month.

The Claude API reports it directly. With fallback credit, a beta that lets a refused request be retried on another model without paying to cache the conversation twice, the outcome appears in the `usage.fallback_credit` object. The `fallback-credit-2026-07-01` beta provides this object; `fallback-credit-2026-06-01` and the two `server-side-fallback` betas don't.

When streaming, the object shows up twice: first in the `message_start` event, then in the final `message_delta`. It describes the one response that carries it and no other. His logger should therefore store one outcome per response, without counting the two stream events as separate credits or reading the object as a total for the conversation.